Some participants are randomized but never receive the study intervention, and one can argue that they had no opportunity to benefit. Leaving them out and keeping every randomized participant with ≥1 dose gives a population that supports the efficacy analysis, or that acts as the primary efficacy population when the protocol specifies so and justifies the choice. In the clinical-trial-protocol skill from Anthropic's anthropics/life-sciences repository, this group, defined only where applicable, is the Modified Intent-to-Treat (mITT) population.